**Questions and answers on Gainsight (CS) in the Claude marketplace**

*What can a user ask about?*

The Gainsight (CS) listing says that product usage, renewal timelines and customer health scores can all be queried from Gainsight CS through Claude. The questions are put in natural language.

*Is it limited to answering single questions?*

No. By the listing's account, Gainsight (CS) also powers autonomous, multi-step workflows. The four it names are QBR prep, expansion plays, risk escalation and renewal playbooks. Renewals therefore appear in two roles: renewal timelines are something to query, and renewal playbooks are something a workflow carries out.

*How far do those workflows reach?*

The listing puts it this way: "With unified, real-time context from Gainsight CS, your AI workflows can identify and execute actions across your entire customer book of business." The claim covers both finding an action and performing it.

*Which tools does it include?*

Fourteen tools are named for Gainsight (CS), in this order:

1. `manage_cockpit_actions`
2. `manage_success_plan_actions`
3. `resolve_user`
4. `resolve_company`
5. `resolve_relationship`
6. `get_records`
7. `create_timeline_activity`
8. `fetch_timeline_activity_list`
9. `get_activity_types_config`
10. `get_object_metadata`
11. `get_picklist_values`
12. `fetch_cta_list`
13. `fetch_success_plan_list`
14. `run_query`